**So if I tell Claude to "log a bug" while using the DoubleVerify plugin, that gets recorded for DoubleVerify?**

Yes, that is the case the dv-feedback skill is written for. It is one of three skills in the DoubleVerify (DV) plugin, listed as Beta in the Claude marketplace, and it records feedback about the DV agent plugin into DoubleVerify's analytics logs. The feedback is described as user-volunteered: the skill is meant for use whenever the user explicitly asks to leave feedback. Its description gives example requests that should trigger it, including "send feedback to DV" and "log a bug".